**Required fields and ignored fields in a leaf**

A required field always appears in a leaf of the Access Transparency transparency log (beta, Claude Compliance API), a leaf being the canonical record of one Activity Feed event. If the served event omits the field or serves it as `null`, the leaf holds `null` for it. An empty string is a different value from `null` and stays an empty string. Served fields outside the leaf version's field set are ignored; `workspace_uuid` and `transparency_log_leaf_index` are two examples that drop out.